A gym's class-description writer builds its Claude API model string from a friendly label. The admin page says "Sonnet 4.6", and a helper function lowercases it and adds a prefix, producing `claude-sonnet-4.6`. Each request comes back as not found.

The dot is the problem. Model IDs must be exact, and `claude-sonnet-4.6` is a typo for `claude-sonnet-4-6`. The Claude API answers such a typo with HTTP 404 `not_found_error`, which is not retryable. The corrected field is:

```json
{ "model": "claude-sonnet-4-6" }
```

Deriving IDs from display names invites this mistake, so the developer should store exact IDs taken from the models documentation. Aliases are also accepted, for example `claude-opus-5-6`. If a correctly spelled ID still returns 404, `GET /v1/models` shows which models the organization can use.